**Runbook: cutting off a compromised or retired app**

An iOS or macOS app that uses App Attest reaches the Claude API through an app integration, the Claude Console entry holding its Apple Developer Team ID, its bundle IDs and the workspace that pays for usage. Revoking that entry stops the app.

Know the reach of the action before taking it. Revocation cannot be undone. It applies to every bundle ID in the integration, and one integration can hold as many as 32. App Attest tokens normally last 1 hour, but revocation does not rely on that expiry: outstanding tokens are revoked, and devices lose the ability to request replacements.

To revoke:

1. Open the App integrations page at `platform.claude.com/keys/app-integrations`.
2. Locate the integration. Entries from all workspaces in the organization appear together, and the **Workspace** column shows where each belongs. Use the **Workspace** filter to view only one.
3. Open the three-dot **More actions** menu at the end of the row, choose **Revoke**, and confirm.

A retired app needs nothing more. For an app that should come back, build a replacement. On the same page, click **Create app integration** and supply a name, the workspace to bill, the Team ID and the bundle IDs. The new integration has its own client ID in the `clid_...` format, displayed on its **Overview** tab. Update the app so that it passes this value to `.appAttest(clientID:)` in the Claude for Foundation Models Swift package (in beta, requiring the OS 27 betas).